**Case Notes: Where Claude Does the Work at Pendo**

Pendo, a provider of product analytics and AI tools, relies on Claude in its product and in its internal operations. These notes take the two areas in turn, drawing on Anthropic's customer Q&A with the company.

**In the product.** Novus detects and fixes usability issues in customer applications and runs on Claude Managed Agents, a suite of composable APIs for building and deploying cloud-hosted agents. The Q&A states its purpose in terms of a widening gap: the faster teams ship with AI, the further what is deployed drifts from what is understood. Novus exists to close that gap automatically. Because infrastructure, reasoning and tool routing are handled by Claude, the Q&A says, Pendo's team is free to concentrate on turning real user behavior into better products.

**In finance and people analytics.** Chief AI Officer Zain Lakhani said these two teams use Claude Code for everyday work. Someone on those teams might query financial data, build a board memo or create a dashboard, which are the three tasks he named.

**What employees are given.** Pendo maintains an in-house package of skills and distributes it to employees. Lakhani said it includes finance skills and Excel skills, and that it combines skills taken from the public library with custom ones.